Seasonal staff at a ski resort arrive in waves, and the developer wants a script that invites each person to the resort's Claude Enterprise (claude.ai) organization, files them into a department group, and removes them in spring.

The Admin API gained user management on July 14, 2026, in beta for all Claude Enterprise organizations. Whether a request needed a beta header depended on the resource.

Member and invite requests took none. These cover listing members, looking them up by email address, changing a role, removing members, and sending or withdrawing invites.

Requests that manage groups and their membership, or read custom roles, required this header:

```
anthropic-beta: ce-user-management-2026-07-13
```

In the resort's script, the invite and removal steps go out plain, and the step that adds someone to a department group carries the header.